The Linked billing approval flow (beta, Claude API) has four screens, and each displays the app's name and a **Cancel** button. On **Select an organization**, the person picks the Claude organization to link. **How it works** explains that the organization pays for this usage at its own rates, and the person clicks **Continue**. **Set a monthly spend limit** covers the app's spend cap. The last screen shows what the app can do, cap included, and ends with **Link and authorize**.